An insurance broker keeps careful track of who owns each customer record and where each prospect came from, and he does not want those labels overwritten when a new person is added after an email exchange. Under the `crm-autopilot` skill in Anthropic's small-business plugin, they are not touched: `OwnerId`, `LeadSource` and any custom field on a Salesforce `Contact` are user-managed.

The skill writes just four contact fields. `Email` is the primary identifier for lookup and dedupe and is always set on creation. `FirstName` comes from the email signature or calendar invite if available. `LastName` is the third. `AccountId`, the link to the person's company, is set only when the company is unambiguous, meaning an existing Account matches the email domain. Otherwise the skill leaves it blank and says so.